A Model Context Protocol (MCP) server placed in front of AWS Step Functions, Workflows for Google Cloud or an API for CI/CD pipelines abstracts a workflow-based API that already exists. For servers of this kind, the lack of explicit status checks and of result retrieval after completion mattered especially. The proposal that made this argument, and that introduced the task primitive in response, is SEP-1686, created on 2025-10-20.